The `content` of each message returned by the Compliance API (Claude Enterprise) records the work Claude did when a chat in the unified Claude experience continued in a session in the cloud. Such a chat is returned as one chat. A `tool_use` block gives the tool's `name` and `input`, and a `tool_result` block gives its output, matched by `tool_use_id`. Connector text kept in a file can also appear in a `tool_result` block. Coverage has documented exceptions, items that chat messages do not return.